`` `tool_result` blocks must come before other content `` has two fixes in the Claude Messages API, and the location of the offending content decides between them. The error concerns async tools, where a late result is a `tool_result` sent after an earlier result of the same call. Content that shares the late result's `user` message is handled by moving the `tool_result` blocks ahead of it. Content in its own `user` message right before the late result is moved after the results or dropped.